**How a Claude Code token can end up in another organization**

An administrator who restricts claude.ai logins with `forceLoginOrgUUID` should know that not every Claude Code login path checks it. For claude.ai accounts, the organization is verified when a developer logs in from the terminal, the Agent SDK or the VS Code extension. A token can nevertheless be minted in an organization other than the listed one through two commands that apply `forceLoginMethod` and nothing more. Those commands are `/install-github-app` and `claude setup-token`.